**Briefing: Skillfully, a Claude Platform customer**

**Company.** Skillfully is a small recruiting company located in North America and is the subject of an Anthropic case study. It uses Claude to power AI job simulations, which are realistic workplace scenarios in which candidates show their real abilities in action. The simulations are meant to complement conventional resumes and to make skills-driven hiring more equitable and effective for employers and job seekers.

**Reported employer results.** The case study states that employers using Skillfully realized, on average, a 50% reduction in hiring cycle time. It also reports an average 70% decrease in the total cost to hire.

**Employer partners.** Skillfully works with employers such as Ernst & Young and Athena to transform their hiring practices.

**Talent partners.** Through partnerships with CUNY, America Needs You and American Student Assistance, Skillfully opens doors for historically underrepresented talent. Job-seekers like first-generation college students benefit in particular, since traditional hiring often overlooks them.

**Roadmap.** At the time of the case study, Skillfully's plans had two parts:

- For job seekers, it intended to expand Claude's role in personalized feedback and coaching, so that candidates understand their strengths and potential growth areas.
- For employers, it planned for Claude to power new automations that help deliver a brand-positive candidate experience at a global scale.